A developer at a furniture retailer has built a room-styling assistant on the Claude API. Its system prompt says, in capital letters, to discuss only sofas, tables and lamps. The developer assumes that this wording makes the assistant a non-promptable offering, the classification on Claude Platform for products that put limits around Claude.

The prompt helps, but a prompt alone isn't enough. To count as non-promptable, an offering needs limits that the product itself enforces. The retailer's product also has to restrict what end customers can send, what they can see, or both.

To restrict what shoppers see, the developer can use structured outputs so that Claude returns product IDs, which the shop's code looks up and displays. To restrict instructions, the developer writes every instruction and offers shoppers no way to change the system prompt or choose Claude's tools.